Effort should be the first setting to adjust when Claude thinks too much or too little on the Claude API. It controls how readily Claude starts thinking, which is its reasoning before an answer, and how deep that thinking goes. Raise it when answers come back shallow. Lower it when routine requests are too costly or too slow. Only a few models allow thinking to be turned off, and lower effort is the better move to try before that.